Claude has been tending Noah's pull request for an hour. He's curious about what it's allowed to do unattended, and he also wants it to quit before he reworks the design.

That ongoing work, started by `/ship` or `/steward` in Claude Code, is called a watch, and both commands take two arguments for managing it. `/ship terms` or `/steward terms` shows what Claude may do during a watch and what limits it. Noah types it while the watch runs, so that he sees the terms for his code host.

`/ship stop` or `/steward stop` ends the watch. He types it in the session that runs the watch. If Claude is working at that moment, the watch ends when the current turn does, so that turn's pushes and posts still arrive. Pressing `Esc` stops the turn too.